**Question: Our status badge for a Claude Managed Agents session shows "started" several times per session. Is Anthropic sending duplicate webhooks?**

Possibly, but `session.status_run_started` repeats by design. This Managed Agents webhook fires on every transition to `running`, each time agent execution kicks off, so one session can emit it more than once. True duplicates are retries, and they share the same top-level `id`, so dedupe on that value.

Two sibling events are useful for the same badge. `session.status_rescheduled` means a transient error occurred and the session is retrying automatically. `session.status_terminated` means the session ended, and it fires on completion as well as on error, so the badge should not turn red on that event alone. Payloads carry only the event type and resource IDs, so fetch the session to read its current state.